Three things to avoid when issuing Zoom Video SDK join tokens are placing the SDK Secret in client code, using long-lived tokens, and generating signatures for unauthenticated users. Each has a counterpart: sign on the server, keep expiry times short, and validate the user first. These do-and-don't pairs make up the Security Guidelines table in the Zoom plugin's Video SDK authorization reference in anthropics/knowledge-work-plugins.